# Worked example: the spans of a Messages API request that runs a server tool

An application sends one request to the Claude Messages API. The model runs, asks for the `web_search` server tool, the API runs that tool, and the model runs again. In the OpenTelemetry trace, the API's span for the request is `anthropic.messages.create`, and three spans have it as their parent:

1. An `anthropic.model_request` span for the run before the search.
2. An `anthropic.tool_use web_search` span for the search.
3. A second `anthropic.model_request` span for the run after the search.

A model request is one run of a model, so a single API request can contain several. Each of these spans has the kind `INTERNAL` and no children. Both show `gen_ai.request.model`, the model asked for, and `gen_ai.response.model`, the model that ran; the second attribute exists only on spans for Messages API requests. Neither shows `gen_ai.operation.name`, because their parent is the API request's span, which has the attribute instead. Under any other parent the value is `chat`.

Token usage attributes appear on each model request span. On `anthropic.messages.create`, the same attributes total only the model requests directly beneath it, which here means the first and third spans.

Suppose instead that code run by the code execution tool uses `web_search`. The search span then becomes a child of the code execution tool's span. An MCP tool's span similarly has MCP client spans for its call as children.

The request span is one of four possible parents of a model request. The others are an `anthropic.session.turn` span, an `anthropic.compaction` span, and, on the Messages API, the span of a tool that calls a model, such as the advisor tool.